**I'm new to this and a bit nervous about getting financial figures out of a chat window. Does Finaloop say anything about how accurate its answers in Claude are?**

It does make an accuracy claim. Finaloop's plugin listing on the Claude marketplace states that every answer is reconciled to the penny, and it characterizes the results as "numbers you can defend in a board meeting." The claim covers every answer, and the same listing says the plugin works on accrual-grade accounting data drawn from connected sources such as Shopify, Stripe and banks. These statements are the listing's own claims about the Finaloop product.